**Q: Our customer read the whole Cloud Storage setup guide and is asking whether they must do every step. What do I tell them?**

Tell them to do only the Google Cloud steps. A customer who holds their own Google Cloud Storage bucket for Enterprise Frontier Safeguards (EFS) on Claude Platform uses the Terraform file and the two `terraform` commands that you give them, which come from the Claude Console and carry their user profile ID. The remaining steps of the Cloud Storage setup belong to your organization, which registers the bucket. Also tell them where to go when something breaks: they bring failures to you.